Parents send absence notes to a youth soccer league, and a .NET developer wants Claude to return the player and the date as dependable JSON. He has the schema ready as a `Dictionary<string, JsonElement>` named `schema`, but not the call around it.

Structured outputs are the matching Claude API feature: the request includes a JSON schema and the response follows it. A raw-schema request in the Claude C# SDK draws on three namespaces, `System.Text.Json`, `Anthropic` and `Anthropic.Models.Messages`, and goes through the regular `Messages.Create` method:

```csharp
using System.Text.Json;
using Anthropic;
using Anthropic.Models.Messages;

var client = new AnthropicClient();

var response = await client.Messages.Create(new MessageCreateParams
{
    Model = Model.ClaudeOpus5_6,
    MaxTokens = 1024,
    Messages = [
        new UserMessageParam { Content = "Extract the absence: Mia will miss Saturday's match." }
    ],
    OutputConfig = new OutputConfig
    {
        Format = new JsonOutputFormat { Schema = schema },
    },
});
```

`Model.ClaudeOpus5_6` selects `claude-opus-5-6`, one of the supported models. Claude's JSON comes back in the response's text content block. Unsupported schema features return a 400 error.